The sprint plan for a grant-finding assistant sets aside weeks for a search integration, a page downloader and a sandbox for budget calculations, plus code to feed each output back to Claude.

Server-executed tools on the Claude API cover those items. For `web_search`, `web_fetch`, `code_execution` and `tool_search`, Anthropic runs the code. The application enables the tool in its request, and the server handles everything else.

The feedback code drops out of the plan too, because an application never constructs a `tool_result` block for these tools. Responses contain `server_tool_use` blocks showing what ran and what came back, and the assistant normally reads the final answer.

Two exceptions still need handling. The server-side loop can pause, returning `stop_reason: "pause_turn"`, and a turn that also calls a client tool hands control back to the application.